**Checklist for shipping Git inside Kubernetes sandboxes**

Agents get Git, Python, or other extra tools in Kubernetes-hosted Claude Managed Agents (beta) sandboxes through a rebuilt image. Check these points:

- Both images were built from the repository at the release's tag.
- Your registry holds them under the names `cma-sandbox` and `cma-dispatcher`.
- Their tag is the chart's version.
- Any digest pins refer to your own images.

Then name your registry in the `image.registry` setting of the `cma-sandboxes` Helm chart.